**Q: The Claude Agent SDK validates structured output against my schema, so every property I defined is guaranteed to be there, right?**

Only the ones listed in `required` are. When a property is optional and the agent can't fill it, the agent leaves it out, and the object still passes validation. Your code has to test for such fields before using them.

Suppose each TODO item requires `text`, `file` and `line`, while `author` and `date` are optional because git blame data can be missing. In TypeScript:

```typescript
if (todo.author) {
  console.log(`  Added by ${todo.author} on ${todo.date}`);
}
```

In Python:

```python
if "author" in todo:
    print(f"  Added by {todo['author']} on {todo['date']}")
```

Here `todo` is one entry of the `todos` array inside the result message's `structured_output`.